**Where should fixes for a recurring desktop mistake go?**

If an agent exporting spreadsheets trips over the same dialog on every run, the fix belongs in the system prompt as an explicit tip. Tasks you can foresee deserve the same treatment. A workflow that repeats can also be shown: put sample tool calls from a run that worked, together with its screenshots, into the prompt. These examples sit on top of a well-defined task with step-by-step instructions. All of these are prompting practices for the Claude API computer use tool, which lets models such as Claude Sonnet 5.5 operate a desktop through screenshots, mouse and keyboard.